**`CLAUDE_CODE_DISABLE_1M_CONTEXT is set, but the 200K limit isn't enforced for <model>`**

This Claude Code warning reports that `CLAUDE_CODE_DISABLE_1M_CONTEXT=1` is in effect, yet no compaction threshold caps the session at or below 200K. The conversation can therefore grow past 200K. Two responses are available. To enforce the limit, set `CLAUDE_CODE_AUTO_COMPACT_WINDOW=200000`, or set the `autoCompactWindow` setting to `200000`, so that auto-compaction compacts the conversation at the 200K boundary. To let the session use the model's full window, unset `CLAUDE_CODE_DISABLE_1M_CONTEXT`.